Playlists get built over long chats in a DJ's assistant that reads a music catalog through an MCP server. The catalog's access token is refreshed partway through a session, and the developer fears that each refresh means restarting the conversation.

With message threads (beta, header `message-threads-2026-08-12`) on the Claude API, it doesn't. A thread holds the conversation server-side between turns, but the API stores neither MCP server URLs nor MCP authorization tokens. The `mcp_servers` field therefore goes on every request that uses it, continue requests included.

`mcp_servers` is a fixed field with one exception: each server's authorization token can differ between requests. The assistant puts the refreshed token in the next continue request and leaves the rest as it was at creation. Any other difference returns a 400 error with the code `thread_fingerprint_mismatch`. Pointing at a different server requires a new thread, created with the full conversation.